**Q: When did Claude for Word start collecting its redlines in one list? I have a vague memory that it was sometime in December 2026.**

December 2026 is right. Anthropic posted the update to the Claude changelog on December 16, 2026, under the title "Claude for Word now lists its redlines in one place." The entry explains that Claude for Word, the Claude add-in for Word, now lists its edits to a counterparty's markup as tracked changes in one place, so that the user can accept or reject each one. In the changelog, the entry is tagged with the product Claude and the department Legal.